Before paying any supplier, a bookkeeping assistant shows the accountant an Approve button for each action Claude requests. One morning a button offers to pay an invoice that `claude-opus-5` requested just before it refused, although a different model has since finished the turn.

That button should not exist. The assistant uses Resumable Messages (beta, header `resumption-2026-10-08`), where a `fallback` block in an `assistant` message marks the point at which another model took over after a refusal. A tool call that sits ahead of that block in the same `assistant` message and has no result is skipped by the Claude API. The application must not run it, with or without approval.

When building the approval list, the developer locates the `fallback` block and offers no button for any unanswered call above it. The skipped call's block stays in `messages`, because complete blocks go back as received.